**Setting `inference_data_privacy` on a workspace from the command line**

Q: Last step of customer-owned storage setup for Enterprise Frontier Safeguards: attaching the bucket to a workspace with `ant`. Earlier commands needed no extra flags. Does this one?

A: Yes. Any workspace request that sets `inference_data_privacy`, including attach and detach, needs the beta name passed by hand. Give `efs-2026-10-01` to the `--beta` flag:

```bash
--beta efs-2026-10-01
```

Your earlier commands worked without it because the `ant` CLI sends `anthropic-beta: efs-2026-10-01` automatically on External Storage requests, the ones that deal with Anthropic's record of your bucket. It doesn't do that for these workspace requests. Enterprise Frontier Safeguards (EFS) is in beta. The CLI continues to send your credential and the `anthropic-version` header without any flag.